**Q:** I'm writing a Java job and testing with the `ant` CLI. What do the project and tag query parameters turn into there?

**A:** Three parameters cover it in the Usage and Cost Analytics API's project reporting beta (header `analytics-usage-cost-2026-08-24`):

- `group_by` (Java `groupBy`, CLI `--group-by`) takes whatever follows `group_by[]=` in a URL, such as `tags.claude_project[cost_code]`.
- `claude_project_ids` (Java `claudeProjectIds`, CLI `--claude-project-id`) takes the project IDs.
- `tags` (CLI `--tags`) holds each key and its values nested under `claude_project` (Java `claudeProject`).

As JSON, a tag filter looks like this:

```json
{"claude_project": {"cost_code": ["CC-4410"]}}
```

The SDK and the CLI place these in the URL in the same forms that you would write by hand, so a filter's keys and values can still appear in request logs.